The background timer in a meditation app schedules its next login renewal for "NaN seconds from now." It reads a remaining-lifetime number from the token response, and the number isn't there. The app requested `openid email`.

In signing in with Claude, a Beta Service, three token response fields are conditional:

| Field | Present when |
| --- | --- |
| `id_token` | `scope` includes `openid` |
| `refresh_token` | The sign-in included `offline_access` |
| `refresh_token_expires_in` | A `refresh_token` is returned |

The request had `openid`, so the app received an ID token. Without `offline_access`, no refresh token was issued, and `refresh_token_expires_in`, which gives the seconds until that token expires, was absent too.

To get both fields, the developer first turns on **Offline access** on the app's **Permissions** tab, then requests `openid email offline_access`. The timer should run only when the response has a `refresh_token`.